After bringing his work from Claude for Government Web (the web app) into Claude Desktop, a grants officer opens a project he created and finds that two spreadsheets a colleague uploaded are absent. A project that his supervisor shared with him is missing too.

Both gaps match how the import works. It copies your conversations, the files attached to them, and the projects you created, along with those projects' instructions and the files you added to them yourself. Three things stay behind:

- files other people added to your projects
- files you added to someone else's project
- projects other people shared with you

The colleague's spreadsheets fall in the first group and the supervisor's project in the third. The grants officer's own chats, their attachments, and his own uploads to his own projects are what the import is meant to bring over.